**Internal help desk log: three Rate Limits API tickets**

**Ticket 1: "The key my app uses for Claude doesn't work on `/v1/organizations/rate_limits`."**
The requester was using a workspace key. The Rate Limits API endpoints are Admin API endpoints, and no key scoped to a single workspace can call them. We offered the valid choices: a Console Admin API key, an access token holding the `org:admin` scope, or a personal or service account key scoped to the organization, which can do only what its user or service account is permitted to do. The requester then asked about creating an Admin API key on an individual Claude Console account. That isn't possible until the account sets up an organization at `platform.claude.com/settings/organization`, and a claude.ai Team plan organization has no Admin API at all. Our company already has a Console organization, so the Admin API is available through it.

**Ticket 2: "Claude Managed Agents limits are missing from the list."**
This is expected. The organization endpoint covers the Messages API and its supporting resources, with an entry for each rate limit group: the model groups, the Message Batches API and the web search tool. Other products, including Managed Agents, are outside its scope.

**Ticket 3: "My workspace shows only one limit, and `source.type` always says `workspace`."**
Also expected. Without extra parameters, the workspace rate limits endpoint lists just the overrides stored on that workspace. Adding `include_inherited=true` brings in the values inherited from the organization, which arrive marked `{"type": "organization"}`, next to overrides marked `{"type": "workspace"}`.